Before approving an automated reviewer for her department, a staff engineer named Lucía asks who, or what, is really looking at each pull request and how the work is divided.

The Code Review Plugin in Anthropic's claude-plugins-official repository splits the job among four kinds of agents. Two agents check compliance with CLAUDE.md, the repository's guideline files, and there are two of them to provide redundancy for guideline checks. One bug detector looks for obvious bugs, and only in the changes. One history analyzer supplies context from git blame and history.

The fourth kind varies in number. The plugin uses one confidence scorer per issue so that each is scored independently. If the reviewing agents on Lucía's pull request raise five issues, five scorers rate them.